# Worked Example: A Blog Post Becomes Five Formats

A marketer working in Claude.ai has one blog post and wants copy for several channels. Claude Academy's example request names the piece, lists the formats, sets a rule about brand and platform fit, and directs Claude to past work in a connected Google Drive:

```
Repurpose this blog post about AI-powered marketing analytics into multi-channel content:

  • LinkedIn carousel
  • Twitter thread
  • Email nurture sequence (5 emails)
  • Podcast talking points
  • Infographic outline

All content should feel cohesive to my brand but fitting for the platform. To better understand our brand voice, review past work in my Google Drive's 'Social' folder.
```

The request went on to ask for an interactive review page and for individual files.

**The wait.** Claude creates each deliverable one by one, so a multi-file job like this may take longer than usual. A few minutes is the expected time for the whole set.

**The result.** In the example, Claude returned:

| Deliverable | Form |
|---|---|
| LinkedIn carousel | PowerPoint file, 8 slides |
| Twitter thread | 10 tweets |
| Email sequence | 5 emails: problem, solution, evidence, implementation |
| Podcast talking points | Interview outline |
| Infographic outline | Detailed visual specification |
| Showcase | Interactive HTML with tabbed navigation |

**The revision.** Suppose the carousel reads as too dense for its readers. One follow-up message is enough to redirect it:

```
This carousel copy feels too technical for my audience. Rewrite it for everyday users who want main takeaways, not intricate details.
```

The marketer describes the audience and leaves the individual edits to Claude, which adapts its writing style for technical, professional or general readers without needing every change spelled out.